**A role reset instead of a removal in the default workspace**

Sometimes `terraform destroy` changes a service account's role to `workspace_user` and leaves it in the workspace. The Anthropic Terraform provider does this only in the default workspace; in any other workspace, the same destroy removes the service account. The resource with this split behavior is `anthropic_workspace_service_account`. For human users, removal from the workspace is the outcome of destroying `anthropic_workspace_member`. Both outcomes require that deletion protection, where a resource has it, isn't blocking the command.